Finding what a scheduled Claude Managed Agents run produced begins with the most recent `deployment_runs` entry, which holds a `session_id`. With that value, a helper can build the Console URL for the session and call `files.list(scope_id=session_id)` (Python form) to list the artifacts. A newly created deployment does not have to sit idle until its schedule first fires before this can be tried. A run can be started by hand as a smoke test through the beta endpoint `POST /v1/deployments/{id}/run`.